A wildlife researcher named Tomasz has 450 camera-trap photos from one valley and wants Claude to look at them together in a single call. Before writing the script, he needs to know whether one request can hold that many pictures.

The Claude API accepts up to 600 images in a single request, and that number covers all messages in the request combined, not each message separately. An exception applies: for models with a 200k-token context window, the limit is 100 images. On a model with the 600-image limit, Tomasz's 450 photos fit in one request. On a model with a 200k-token context window, he has to split them across at least five requests of no more than 100 images each. Because he is sending multiple images, each photo must also stay within 2000px in height and width, and each counts as tokens according to its dimensions.